Does a warehouse inventory assistant need extra code to avoid paying for its cached prompt twice when Claude refuses and another model takes over? The developer is also considering moving the assistant to Managed Agents.

The answer depends on who writes the retry. Fallback credit, in beta on select models, bills the retry as if the conversation had been on the second model from the start. You need to handle it only when you write the retry yourself on the Messages API. In that case, send the `fallback-credit-2026-07-01` beta header on the first request and the retry, and put the refusal's `fallback_credit_token` on the retry. With server-side fallback or client-side fallback, the credit is applied for you.

Fallback credit is not available with Managed Agents. If the assistant moves there, the token-based retry doesn't come along, and refused turns are handled through the refusals and fallback guidance.